# Why an access problem on the Claude API can be a 403, a 404 or a 400

Access failures on the Claude API are spread over three HTTP status codes, and the code tells you where to look.

A **403 Forbidden**, with error type `permission_error`, has three causes. The first is that the organization or workspace behind the credential is not allowed to perform the operation. The remedy is to open the Console and review the organization's access and the workspace settings.

The second cause concerns a model that the organization can otherwise use. An access requirement, such as a region restriction or identity verification, may still block the request. In that case the error message says what to do, so read it before changing any code.

The third cause is rare. A request passes the API's own access check, and the model server then denies it. This case is recognizable by its exact message:

```
Access to this model requires an access grant your request does not have.
```

Two situations that sound like permission problems come back under other codes. If the organization cannot use a model, the answer is normally a **404** `not_found_error` rather than a 403. If the request carries an `anthropic-beta` header value that the organization is not enabled for, the answer is a **400** `invalid_request_error`.

An error handler that looks for access trouble only under 403 will therefore miss both the unavailable model and the beta that has not been enabled.